**Sending a version or beta values with a federation rule removal**

A DELETE request that disables a workload identity federation rule for a workspace can carry a version string and a list of beta values, and neither is required. The string goes in the `anthropic-version` header, as in this line:

```
anthropic-version: 2026-10-21
```

The list, an array of AnthropicBeta values, goes in `anthropic-beta`. Both are optional headers of Remove Federation Rule Workspace, a beta endpoint of the Claude API.